# Which Claude Code tool handles which multi-agent job

Claude Code can spread work across subagents (helpers with their own context windows), agent team teammates, and your other sessions. Claude generally decides when to use its tools, and the names matter to you when you write permission rules or hook matchers.

**If many subagents should work toward a single answer,** the tool is `Workflow`. It runs a dynamic workflow, which is a script that orchestrates many subagents in the background. You get one consolidated result back.

**If one agent needs to be told something,** the tool is `SendMessage`. It has three kinds of recipient: an agent team teammate, a subagent that Claude resumes by agent ID or name, and another of your Claude Code sessions.

**If a finished subagent has a final report to return,** `SubagentHandback` may carry it. The report goes to whichever conversation receives that subagent's result, and the classifier reviews it before delivery. Claude Code provides the tool only in auto mode and only from v2.1.271 onward, to most subagents other than forks.

**If something has to stop,** the tool is `TaskStop`. It ends a running background task by ID. An agent-team teammate or a named background agent can also be the target, identified by agent ID or name. When the ID matches no task, the error lists the running background agents with their IDs and descriptions, and that list includes agents that another agent spawned.

| Need | Tool |
| :- | :- |
| Orchestrate many subagents | `Workflow` |
| Message an agent or session | `SendMessage` |
| Return a subagent's final report | `SubagentHandback` |
| Stop background work | `TaskStop` |